One user turn can carry both a file and an instruction about it. In Rust, that means an array with a document block pointing at a Files API upload and, after it, a text block telling Claude what to do. When writing the array with the Anthropic Rust SDK, add `.into()` to the `DocumentBlockParam` entry; the text entry made by `ContentBlockParam::text(...)` needs no conversion. The function that takes the array and produces the message is `MessageParam::user`.

```rust
MessageParam::user([
    DocumentBlockParam::from_file_id(&file.id).into(),
    ContentBlockParam::text("Summarize this report."),
])
```